**Q: My colleague opened the Claude Tag setup link I sent and submitted our API key. I assumed it goes live right away, but Claude still can't use the service. What did we miss?**

Submitting doesn't activate it. A credential that arrives through a Claude Tag setup link waits for your approval and becomes active only after you approve it.

Open admin settings on claude.ai and go to the **Requests** tab, which is under **Notifications** or the bell at the top. In Enterprise organizations that have **Home**, the tab is under **Home** instead. Find the **Approval needed** row, click **Review**, then click **Approve** to activate the credential or **Reject** to turn it down.

If you sent the link for a custom connector or for a credential that replaces one at a workspace or channel, also pick the new credential for that place under **Assign access** on the connector's page.